**Fast conditional totals in Excel**

Suppose a sheet needs totals or counts that include only the rows meeting a condition. Array formulas are much slower to calculate than the functions Excel provides for this job, and lighter formulas shorten the time Excel needs for each step. When Claude for M365 writes conditional sums and counts for you, ask it to use SUMIFS, COUNTIFS, and AVERAGEIFS.